**Is the internal-or-customer question on linked cloud accounts something I can just edit afterward?**

Don't count on it. As you link a cloud account in the application for Enterprise Frontier Safeguards (EFS, in beta), Anthropic's Verification Portal can ask whether that account is for internal use or customer use, and changing the answer later can take a support request. The question may not come up for every account, but it pays to be ready. Before you link anything, confirm with your cloud admins and product team how each account is really used, including whether it serves people outside your company, so that your first answer is the right one.